**I'm rendering a transcript UI. How do I pair a search result with the search call that produced it?**

Match on IDs. In the Claude Messages API, a server tool's result block, for example `web_search_tool_result`, has a `tool_use_id` field holding the `id` of its call. A call with `"id": "srvtoolu_01HxbWnMRmbWyMfUtJKC45rA"` pairs with the result whose `tool_use_id` has that value.

The pair can span two responses. If Claude called the server tool alongside a client tool (one your code runs), the API defers the server tool until you send your `tool_result` message. For a server tool Claude called directly, its result block is then the first item in the next response's `content`. Your matching should therefore look across messages, not only within one.